**Progress text: which starting models can lose it silently**

Progress text between tool calls can disappear from an interface after a move to Claude Opus 5.6, and the Messages API raises no error about it. Two groups are exposed. Claude Opus 5, 4.8, 4.7, 4.6, 4.5, 4.1 and Claude Sonnet 5 return all text between tool calls in `text` blocks. Claude Sonnet 5.5 with the `between_tools` thinking type returns a summary in each progress update. Claude Opus 5.6 hides progress updates, meaning text longer than a sentence or two, by default.